**The three layers of MCP progressive discovery: catalog, inspect, execute**

The three-layer approach is a common implementation of progressive discovery in Model Context Protocol (MCP) hosts, where tool definitions enter context on demand.

1. **Catalog:** the model searches the available capabilities.
2. **Inspect:** the model fetches the full definition of one tool.
3. **Execute:** the model calls the tool with full knowledge of its interface.

The layered principle holds regardless of retrieval mechanism. Strategies such as embeddings or subagents keep the layers and substitute a different retrieval mechanism in the catalog layer.